**I archived an old local session in the Claude Code VS Code extension, then opened it and sent one more question. Now it's back in my session list. I think sending the message is what did it. Am I right?**

You are. Claude Code 2.1.336 changed how the VS Code extension treats archived local sessions: when you send a message in one, it returns to the session list. The trigger that the changelog names is sending a message, which is exactly what you did.

The change is described for local sessions specifically. In practice, if you resume a conversation in an archived local session by writing to it, expect to find it listed with your other sessions afterward.